Registry, Inspector, Documentation, Server Identity and every official SDK group were Steering groups in the Model Context Protocol (MCP) community that received the same suggested destination: Working Group status, meaning a group that pushes specific solutions forward through deliverables. Two more carried qualifications. Governance faced retirement instead if it had no work left, and Agents was scoped to Long Running / Async Tool Calls. These assignments were part of the suggested migration path in SEP-1302, created on 2025-08-05 and kept as a historical record with Final status.